After giving the MCP Inspector a key and certificate, Olu sees the web interface load over `https`. While mapping ports for his team, he notices that two other Inspector listeners still speak plain `http`, and he suspects a typo in his setup.

His configuration is fine. `INSPECTOR_TLS_KEY_PATH` (the PEM private key) and `INSPECTOR_TLS_CERT_PATH` (the PEM certificate or chain) cover only the UI listener. The MCP Apps sandbox listener (default port `6275`) and the app-origin listener (default port `6278`), which serves MCP Apps that declare `_meta.ui.domain`, stay on `http`.

The two variables also affect one feature of the Inspector's CLI client. When both are set, the CLI's `--print-handoff` flag emits a deep link that starts with `https://`, matching the scheme the web UI is served on.